Every night, a small newspaper's archive tool tags old photographs with Claude's help. Its maintainer, Farid, spends more time patching the home-grown code that shuttles between the model and the tools than improving the tags. He wants that code gone, yet he still wants to be the one who operates the program.

The Claude Agent SDK fits this case. It provides the agent loop (the step-by-step cycle Farid has been hand-coding) and tool execution, and both run in a process that he operates.

It is the middle option of Claude's three build paths. The Messages API would give him more control but leave him writing the loop and running his own tools and infrastructure. Claude Managed Agents would go further than he wants, because Anthropic then hosts the loop, tool execution and runtime. Farid replaces his hand-built loop with the Agent SDK and keeps operating the process.